Requests for older Haiku versions split two ways on the Claude API. Asking for "haiku 3" or "haiku 3.5" names a retired model, so the suggestion is Claude Haiku 5.5, `claude-haiku-5-5`. That retired status extends to Microsoft Foundry, Claude Platform on AWS and Anthropic-managed Google Cloud, while Amazon Bedrock and Google-managed Google Cloud decide timing themselves. Asking for "haiku 4.5" can be honored directly with `claude-haiku-4-5`, the ID of Claude Haiku 4.5.